`disableBrowserExternalNavigation`, the managed key that blocks external browsing in the Claude Code desktop app, needs extra care on some machines. If the computer running the desktop app receives no other Claude Code managed settings, the administrator should also set `parentSettingsBehavior` to `"merge"` in the managed settings they create:

```json
{
  "disableBrowserExternalNavigation": true,
  "parentSettingsBehavior": "merge"
}
```

Windows adds another consequence: once a managed settings file is created, users lose WSL sessions until the administrator allows them.